Treating every message without arrival details as human-written produces errors in remote session transcripts from the Compliance API for Claude Enterprise. An app posting through a person's Slack account, or Claude answering from that person's own session, can show up with the `user` role and no `delivery` object. When present in Claude Tag, `delivery` describes how a message arrived and, where recorded, its sender; it accompanies most messages from other Claude sessions and other bots' Slack posts.